**The `effort` option of `$.model.fork` (Claude Code 2.1.318)**

`$.model.fork` is available to mods in Claude Code, Anthropic's agentic coding tool, and version 2.1.318 gave it an `effort` option. With that option, a mod can run a quick side job at `low` no matter which effort level the session itself is using. The result that comes back from the fork reports the effort that was sent.